Up to 5,000 characters of prompt text could be passed to Claude Code through a link as of version 2.1.85, dated March 26, 2026, with long pre-filled prompts showing a "scroll to review" warning. The text travels in the query of a deep link, `claude-cli://open?q=…`. Which terminal such a link launched had changed in 2.1.84, also on March 26, 2026: the preferred terminal replaced the first one detected.